Marisol runs a neighborhood bakery, and her accountant has asked for whatever she has once March is wrapped up. She wonders what she will actually be handing over: a spreadsheet, a report, or a pile of exports.

The month-end-prep skill in Anthropic's small-business plugin, kept in the GitHub repository anthropics/knowledge-work-plugins, settles this in a document called the Close Packet Format Reference. It defines the close packet, the deliverable for a month's books, as two files. One is an xlsx workbook, which holds the detail in sheets such as the profit and loss statement (P&L), the reconciliation and the open action items. The other is a PDF summary that fits on one page. The plugin does not provide financial or tax advice, and its outputs should be reviewed by Marisol and, where appropriate, a qualified professional before use.